**Case study: an approval queue with two pending calls**

A purchasing app uses Claude Managed Agents (beta, header `managed-agents-2026-04-01`) with async tools, so the agent runs scripts and each script calls tools. Two scripts have each called a custom tool that the app's code answers, one for order A and one for order B. The thread is idle with `requires_action`. The team traced two failures, both `exhausted` errors, meaning `session.error` events whose `retry_status` has the type `exhausted`.

**Run 1: the queue survives.** The app answers the call for order A. As the server starts the thread again, an `exhausted` error from outside a model request occurs. The call for order B still waits, so the thread goes idle with `requires_action` once more and both scripts stay open. The answer for order A hasn't been read at this point. It stays unread until the thread gets its next input, such as the answer for order B. A message sent in place of that first answer would have stayed unread in the same way.

**Run 2: the queue is cleared.** This time the `exhausted` error occurs because the thread isn't allowed to use its model. That error, like one raised because the thread isn't allowed to run, isn't a stop. Most stops leave scripts open, but at errors of this kind the server ends the thread's scripts and closes their calls. A closed custom tool call gets a `user.custom_tool_result` event with `is_error` set to `true`.

| | Run 1 | Run 2 |
| --- | --- | --- |
| Scripts | Stay open | Ended by the server |
| Waiting call for order B | Still waits | Closed |
| A later answer for order B | Serves as the thread's next input | Has no effect on the call |